Three turns into a session with a garden-design assistant on Claude Opus 5.6, a customer realises that the plot width given in turn 2 was wrong. The developer is weighing whether to overwrite that message, patch the system prompt, or add a correction, and wants to know what each costs.

Under the prefix check on models with preserved thinking, including Claude Opus 5.6, a change invalidates only the thinking blocks that already follow it. Earlier thinking, and thinking that Claude produces afterward, stays valid.

- Overwriting message 2 leaves thinking 1 valid, invalidates thinking 2 and 3, and leaves the new thinking 4 valid.
- Changing `system` or `tools` invalidates thinking 1, 2, and 3; thinking 4 is valid.
- Adding the correction as message 4 keeps all four blocks valid.

The correction therefore belongs in a new message at the end.